`session_actor` is the `created_by` type of a memory version that an agent wrote through a memory tool, in the beta Claude Managed Agents memory store API on Amazon Bedrock. It carries three IDs: `session_id` (`sesn_...`) for the session, `session_thread_id` (`sthr_...`) for the thread whose agent made the call, and `tool_use_id` (`sevt_...`), the `id` of the call's `agent.tool_use` event.

```json
"created_by": {
  "session_id": "sesn_011CZkZAtmR3yMPDzynEDxu7",
  "session_thread_id": "sthr_011CZkZVWa6oJjw1rgXZpnBt",
  "tool_use_id": "sevt_011CZkZHLu7fYzm1hXNPeRjv",
  "type": "session_actor"
}
```